A plant geneticist wants to see how his planned study stacks up against the best work in his field, and he asks what he should have ready before the literature search begins.

In Anthropic's bio-research plugin, the scientific-problem-selection skill's Optimization Function Selection reference has Claude benchmark impact using PubMed, and it lists three questions for Claude to put to the user:

- What papers should be analyzed as benchmarks?
- What search terms capture the field's impact exemplars?
- Are there specific journals or authors whose framing to emulate?

Impact exemplars are defined there as papers the user considers high-impact in the field, so the user's own judgment is an input to the search. The geneticist can prepare by listing the papers he admires, the terms that would retrieve work like them, and any journals or authors whose way of presenting results he would like to follow.